Five minutes is the default lifetime of a cached Claude prompt prefix, and a developer who needs longer can set the 1-hour duration. The cache type, unlike the duration, offers no choice: prompt caching supports a single one. In the Python SDK, automatic caching names it through this argument to `client.messages.create`:

```python
cache_control={"type": "ephemeral"}
```

That one supported type is `ephemeral`.